`ANTHROPIC_AUTH_TOKEN` should hold an access token, and `ANTHROPIC_API_KEY` should be unset, whenever Claude Admin API code invites people or adds, changes or removes members in a Claude Console organization. The second half matters because the Claude SDK and the `ant` CLI send the API key when both variables are set. The commands below sign in with the `org:admin` scope under a separate profile and export the token. They belong in a shell kept for administration, and the sign-in also makes `admin` the CLI's active profile in other shells until you switch back.

```bash
unset ANTHROPIC_API_KEY

ant auth login --profile admin --admin
export ANTHROPIC_AUTH_TOKEN=$(ant auth print-credentials \
  --profile admin --access-token)
```